`claude-haiku-5-5` is the single version 5 Haiku entry on a support list where Sonnet, Opus and Fable have three version 5 entries each. For Sonnet they are `claude-sonnet-5-6`, `claude-sonnet-5-5` and `claude-sonnet-5`. Opus contributes `claude-opus-5-6`, `claude-opus-5-5` and `claude-opus-5`, and Fable adds `claude-fable-5-2`, `claude-fable-5-1` and `claude-fable-5`. The list names the models supported when an approved company offers Enterprise Frontier Safeguards (EFS) to its customers, which is in beta.